**Q: Our collector gets token counts and durations from Claude Desktop, but no actual conversation text. How do I turn that on, and would Anthropic see it?**

Message content is left out of the Claude Desktop on third-party (3P) export by default. To include it, set `otlpContentCapture` to an array of the categories you want, chosen from `userPrompts`, `assistantResponses`, `toolDetails`, `toolContent`, and `rawApiBodies`. An example array is:

```json
["userPrompts", "toolDetails"]
```

Captured content is sent only to the collector address you configured in `otlpEndpoint`, and Anthropic does not receive it. Check what each category covers before listing it, because `userPrompts`, for instance, also captures model responses by default.